**A home-made workflow language for a veterinary supplier**

A veterinary supply shop invented a small JSON format for "repeat" and "if" steps so its assistant could chain product, price and shipping tools. The format keeps growing, and bulky price lists still flood the prompt.

Programmatic tool calling on Claude Platform replaces it with Python. Tools are presented to Claude as callable Python functions, which draws on Claude's training on large amounts of code. A supported model such as Claude Sonnet 5.6 expresses chained calls, loops and conditionals as ordinary control flow, with no model round trip for each step. Its code filters and aggregates large outputs, or writes them to files, and only the final output enters the context window.

The shop needs the code execution tool at version `code_execution_20260120` or later. Strictly sequential workflows, where Claude must reason over each result before the next call, are a weak fit.